**Q: Our Managed Agents project uses Anthropic TypeScript SDK 0.95.0. I assumed deployments came in that release along with webhooks, but I can't find them. What am I missing?**

Deployments came later. Version 0.95.0 of the Anthropic TypeScript SDK (2026-05-06) added four things for Claude Managed Agents: multiagents, outcomes, webhooks and vault validation. Deployments were not part of that list.

Support for Managed Agents deployments arrived in version 0.104.0 (2026-06-09), which also added environment variable credentials. Upgrading to 0.104.0 or later gives you both sets of features. If you want webhook events about deployments, you need one more step up, because version 0.109.0 (2026-06-30) added agent and deployment webhook events.